Gideon is migrating a large monorepo and wants the frontend, billing, and reporting work to keep moving side by side. He has been launching more and more helpers from one Claude Code conversation, and their returned results keep filling it up.

Those helpers are subagents, which work within a single session and return their results to the main conversation. Many detailed results can consume significant context there.

For work that needs to keep running in parallel, or that won't fit in one context window, Claude Code's separate sessions are the better fit. Gideon can run each stream of the migration in its own session and let Claude pass findings between the sessions. Subagents remain useful inside each session for self-contained tasks that return a summary, such as running tests and reporting the failures.